No encryption protects the file that carries your Claude Desktop data from an old computer to a new one, so how you handle it matters at each step. It should stay private, travel between the machines only by a method your organization permits, and be deleted, every copy included, once it is no longer needed. The file in question is the zip export that Claude for Government users make from Settings, under Import and export, when their organization allows the move.